# Glossary: The Vocabulary of Transparency Log Leaves

These terms describe the transparency log that Anthropic keeps for an organization with Access Transparency enabled. The log is in beta and is read through the Compliance API.

**Leaf entry.** The bytes that represent one Access Transparency event in the log. The first byte names the schema version. The remaining bytes are UTF-8 JSON of that version's fields, canonicalized under RFC 8785 (JSON Canonicalization Scheme) from the event as the Activity Feed serves it.

**Leaf hash.** The RFC 6962 hash of an entry, `SHA-256(0x00 || entry)`.

**Interior node.** A Merkle tree node above the leaves, hashed as `SHA-256(0x01 || left || right)`.

**Leaf version.** A fixed set of fields, each marked required or optional. A new field, a new event type, or a changed rule always arrives under a new version byte.

**Version `0x01`.** Eleven required fields and nothing optional: `id`, `type`, `created_at`, `accessed_at`, `organization_id`, `organization_uuid`, `workspace_id`, `accessor_department`, `reason_code`, `actor`, and `resource_details`.

**Version `0x02`.** The same eleven required fields plus optional `user_profile_id`, the ID of the user profile under which the accessed or preserved data was created.

**Mixed log.** A log that holds leaves of several versions. This is normal, because a leaf is never edited or re-hashed and keeps its version permanently. After a log starts writing a version, every new leaf uses that version until the next one begins, even for events that carry none of its optional fields.

**Entry bundle.** A run of consecutive raw leaf entries served at `GET /v1/compliance/transparency_log/tile/entries/{index}`. Code that reads entries must refuse a version byte it does not know, and any leaf whose `type` is something other than `anthropic_access` or `cmek_preserve`.